An upgrade is on the roadmap for a university's course-advising chatbot, which uses Claude Sonnet 5.5 through the Messages API on Amazon Bedrock and condenses semester-long chats on request. The team is considering Claude Sonnet 5.6 and wants the condensing to keep working.

That step uses on-demand compaction (beta `compact-2026-09-04`), which returns a summary block to replace older messages. Amazon Bedrock's Messages API offers it in beta for fewer models than the Claude API does: Claude Fable 5.1 and 5, Claude Mythos 5.1 and 5, Claude Opus 5.5, 5, 4.8 and 4.7, Claude Sonnet 5.5 and 5, and Claude Haiku 5.5.

Claude Sonnet 5.6 is absent from that list, as are Claude Sonnet 4.6, Opus 5.6, Opus 4.6, Fable 5.2 and Mythos 5.2. The team can stay on Sonnet 5.5, or use `bedrock-runtime`, which lists Sonnet 5.6 through InvokeModel.